A gift shop owner schedules her posts through Buffer, and her HubSpot plan lacks social scheduling. She needs her approved posts in a form that Buffer can take in. When HubSpot staging is not available, the social-content-engine skill in Anthropic's Small Business plugin has Claude export a CSV for import into Buffer, Later or the user's scheduler of choice. The column headers and an example row are:

```
Date,Time,Channel,Caption,ImageURL,Status
2026-06-03,10:00 AM CDT,Instagram,"Summer Sale: 30% off candles ☀️ ...",https://canva.com/export/...,Scheduled
```

Each row carries the date, time, channel, caption, image link and status of a post. Claude is to tell the user: "I've prepared a scheduling CSV since your HubSpot plan doesn't include social staging. You can import this into Buffer or Later. [file path]"